The repercussion of Tier 3, the custom API wrapper rung of the Claude for Manufacturing plugin's access ladder, is that "you now maintain an integration." Vendor API version changes arrive without warning, and the wrapper's surface has to be re-tested against them. The ladder warns that this is where "an afternoon" becomes "a week" if the scope isn't held narrow, and its instruction is to hold it narrow.